A logistics company's agent builds weekly route-cost workbooks against a demanding checklist. On hard weeks the developer sees that the allowed revision rounds have run out, yet the agent takes one more turn, and she wonders whether another review is coming.

None is. In Claude Managed Agents (beta, header `managed-agents-2026-04-01`), an outcome is a target result that a grader scores against a rubric, with rounds capped by `max_iterations` on the `user.define_outcome` event (default 3, maximum 20). When `span.outcome_evaluation_end` reports `max_iterations_reached`, one final acknowledgment turn follows, and then the session transitions to `idle`. The grader does not evaluate again.

Her code should therefore stop expecting evaluation events for that outcome and wait for `idle` after the extra turn. If three rounds are routinely too few, she can set a higher `max_iterations`, up to 20, when defining the next outcome.